**Porting note: moving an OAuth health check from Python to Go and TypeScript**

A Python script diagnoses refresh failures for `mcp_oauth` credentials, the vault entries that hold a user's OAuth tokens for an MCP server in Claude Managed Agents (beta, header `managed-agents-2026-04-01`). Its core is one call:

```python
validation = client.beta.vaults.credentials.mcp_oauth_validate(
    credential.id,
    vault_id=vault.id,
)
print(validation.status)
```

The printed value is `"valid"`, `"invalid"` or `"unknown"`.

**What stays the same.** The operation identifies the cause of a failed refresh so the caller can choose a response suited to the error type. Its REST endpoint is `POST /v1/vaults/{vault_id}/credentials/{credential_id}/mcp_oauth_validate`, and the port needs the same two inputs, a vault ID and a credential ID.

**What gets renamed.** Go uses `client.Beta.Vaults.Credentials.MCPOAuthValidate(...)` and exposes the top-level status as `Status`. TypeScript uses `client.beta.vaults.credentials.mcpOAuthValidate(...)`. For later ports, Java and PHP share the TypeScript name `mcpOAuthValidate`, C# spells it `McpOAuthValidate`, and Rust keeps Python's `mcp_oauth_validate`.

**What the port should log.** The response is a `vault_credential_validation` object, and two nested parts explain the status:

- `mcp_probe` covers the MCP handshake step that failed. It has a `method`, for example `initialize`, and an `http_response` containing `status_code`, `content_type`, `body` and `body_truncated`.
- `refresh` covers the refresh that was attempted. It has its own `status` and `http_response`.

**A case to handle.** The `http_response` under `refresh` can be `null`. One such result pairs `"has_refresh_token": false` with this block:

```json
"refresh": {
  "status": "no_refresh_token",
  "http_response": null
}
```

Logging code in Go or TypeScript should test for the null value before reading anything from it.